**Changing what Claude's replies look like on screen**

A programming instructor projects Claude Code during class. She wants students to attempt each exercise first, so she had been covering part of the screen with another window whenever Claude wrote out a solution.

A hook can handle this at display time. Claude Code 2.1.152 (May 27, 2026) added a hook event named `MessageDisplay`. A hook event is a point at which Claude Code runs a user's hook, and this one lets hooks transform or hide assistant message text as it is displayed. The instructor can write a hook for the `MessageDisplay` event that hides the solution text, or one that rewrites it into a shorter form, before the class reads it. It needs Claude Code 2.1.152 or later.